A data-warehouse copilot runs queries that take minutes. All its tool replies pass through an SDK convenience helper that fills in an error flag automatically. The developer now wants to tell Claude that a query is still in progress, and later whether it failed.

Async tools on the Claude Messages API do this with a `status` field on the `tool_result` block, such as `"running"` for the immediate answer or `"failed"` for a call that went wrong. One rule affects the helper: a single block can't hold both `status` and `is_error`. When an SDK helper sets `is_error` on its own, skip it and construct the block by hand. In Python, with `tool_use_id` holding the ID of Claude's call:

```python
result = {
    "type": "tool_result",
    "tool_use_id": tool_use_id,
    "content": "The query timed out.",
    "status": "failed",
}
```

The failure is expressed through `status`, and `is_error` is absent.